**Authenticating a Zoom recording download after a webhook**

When a webhook triggers the download of a Zoom recording, the app can authenticate with a token that the webhook payload itself supplies, placing it in the Authorization header:

```bash
curl -L -H "Authorization: Bearer DOWNLOAD_ACCESS_TOKEN" \
  "https://zoom.us/rec/archive/download/xyz"
```

That token is `download_access_token`. Some credential is always needed, because recording links are generated dynamically and demand authentication, whether they come from a webhook or an API response. The method that the partner-built Zoom plugin's API Architecture guide recommends is the app's Bearer access token in the same header. The link being fetched is the recording's `download_url`.